An engineering manager at a media company wants to know how long jobs wait before one of the team's own sandboxes takes them on for a Claude session. A colleague has been noting times in a spreadsheet.

The Claude API (beta) records the moment already. Each work item in a self-hosted environment is a `BetaSelfHostedWork` object, and its `acknowledged_at` field is an RFC 3339 timestamp for when the item was acknowledged and assigned to a self-hosted sandbox. Setting it beside `created_at`, the RFC 3339 time the work was created, gives the interval she is after. The field's type is string or null, so any report has to handle a null value. The object is returned by Acknowledge Work, which the pre-built environment worker in the SDKs and CLI calls automatically.